**The `type` field in streamed Agent SDK messages**

The `type` field names the kind of Claude Agent SDK message that a streamed JSON payload holds. On the server from the Claude Cookbook notebook "Hosting your agent" (May 22, 2026, Python SDK), each message's JSON includes it. The value `AssistantMessage` marks the agent's reply. The value `ResultMessage` marks the closing summary of the run, which is sent just before the stream's terminating `event: done` line.

```
"type": "AssistantMessage"
"type": "ResultMessage"
```